**Where do MCP auth extension specs live?**

In the GitHub repository `modelcontextprotocol/ext-auth`, at https://github.com/modelcontextprotocol/ext-auth. Authorization extension specifications for the Model Context Protocol (MCP) land there through pull requests, and the MCP Authorization Interest Group stewards the repository.

If you want to add an extension, the usual route is to pitch the problem to that group first, in the `#auth-ig` channel on the MCP Contributors Discord or on its biweekly call. An official extension in ext-auth is one possible home the group considers, next to the core specification, an unofficial extension, or an upstream standards body. Stewardship doesn't include acceptance, which remains with Maintainers and Core Maintainers.